The builder of a collaborative grant-writing platform runs her systems on Amazon Bedrock. She wants Claude to revise individual passages of a proposal, and she needs to know what the integration involves and whether her cloud offers it.

What she needs is the text_editor tool, which Anthropic introduced on March 13, 2025 in the same announcement as its token-saving updates for Claude 3.7 Sonnet. It lets Claude make targeted edits to specific portions of text. Implementation has two parts: developers provide the text_editor tool in their API requests, and their application handles the tool use responses. At announcement, the tool was available on the Anthropic API, Amazon Bedrock and Google Cloud's Vertex AI, so her platform was covered. Anthropic directed developers to its documentation to get started.